**ID-JAG claims and permissions in MCP Enterprise-Managed Authorization**

ID-JAG claims include scope and resource information carried inside an Identity Assertion JWT Authorization Grant, the token that an enterprise identity provider issues under the Enterprise-Managed Authorization extension of the Model Context Protocol (MCP). The MCP Authorization Server uses the claims to determine who the employee is and what the employee can access. Its job is to map them to permissions, defining its authorization logic on the basis of these claims.